**My manager wants a checklist for onboarding us to Claude Platform on AWS. How many stages should it have?**

Plan for four. Claude Platform on AWS, the Anthropic-operated Claude API platform that you access and pay for through your AWS account, is set up in this order:

1. Sign up on the Claude Platform on AWS service page in the AWS Console.
2. Complete the setup of your Anthropic organization.
3. Note your workspace ID.
4. Sign in to the Claude Console.

The first stage takes place on the AWS side, where AWS handles the AWS Marketplace subscription. The second creates the Anthropic organization tied to your AWS account. In the third you record an ID that starts with `wrkspc_`, and the fourth gets you into the Claude Console through AWS IAM.